# Which API errors Claude Code shows at once, and which get one more try

Auth errors, rate-limit errors, request-size errors and transport errors reach a Claude Code user right away. An unexpected non-retryable rejection from the API was handled differently starting with Claude Code 2.1.166, released June 6, 2026: the turn got exactly one more attempt. That single retry ran on the fallback model.